Asking Claude for direct quotes from the underlying text before any analysis or recommendation, approving a multi-step task one step at a time instead of in a single final review, and splitting roles among several AI agents so that one creates while others inspect separate portions are three ways to restructure work with Claude. Claude Academy participants took them up after a Claude error got past them. Anthropic documented these habits in its study of discernment, which concerns the accuracy and relevance of AI output, published as the Education Report on how people check Claude's work.